**Tearing down a module with a Claude Tag workspace resource and a Bundle target in it. What actually changes afterward?**

The two resources behave differently when destroyed:

- `anthropic_beta_claude_tag_slack_workspace`: Terraform stops managing the Slack workspace, and the workspace keeps its Claude Tag settings.
- `anthropic_beta_claude_tag_bundle_target`: this resource attaches a Bundle to a channel or workspace, and destroying it detaches that Bundle.

After the teardown, the workspace still has whatever settings it stored, but the Bundle is no longer attached through that target. To keep the attachment, take the Bundle target out of Terraform with a `removed` block or `terraform state rm` instead of destroying it. These rules cover the Claude Tag API, which is in beta and available to Claude Enterprise organizations only.